**Q: Which request headers carry multiple values in the Claude SDKs, and can I tidy up the value names?**

A: The shared Claude SDK rules in the anthropic-sdk-rust CLAUDE.md name two headers that hold a list: `anthropic-beta` and `x-stainless-helper`. Both are comma-joined. For `x-stainless-helper`, contributors merge values through the existing helper.

Renaming one of the `x-stainless-helper` values is not allowed. Those values are shared with the other SDKs, and telemetry matches on them, so each existing value keeps its exact spelling.